A data scientist has to design a test for her company's AI agent. Toy questions won't show whether it can handle real work, and she needs something solid to grade answers against.

OffDeal's internal eval, described in Anthropic's case study, is a working example. OffDeal is an AI-native investment bank, and the eval is a benchmark that scores the accuracy of Archie, its agent built on the Claude Agent SDK. The test queries are complex, multi-part mergers and acquisitions (M&A) questions executed over real production data. They often span 10 million to more than 100 million tokens of deal context. Each test case is evaluated against actual deal outcomes and human-verified data. On this benchmark, OffDeal's score went from 25% to 85% after it switched to the Agent SDK and iterated on MCP design and prompting.